**Claude Code spend per user: which API, which params?**

Call the cost endpoint of the Usage and Cost Analytics API (beta) with `products[]=claude_code&group_by[]=actor`. The first part keeps only Claude Code cost, and the second splits it by the identity that made the requests.

```bash
curl --globoff "https://api.anthropic.com/v1/organizations/analytics/cost?\
starting_at=2026-09-01T00:00:00Z&\
ending_at=2026-10-01T00:00:00Z&\
products[]=claude_code&\
group_by[]=actor" \
  -H "anthropic-version: 2026-10-21" \
  -H "anthropic-beta: analytics-usage-cost-2026-08-24" \
  -H "x-api-key: $ANTHROPIC_API_KEY"
```

This API serves both Claude Console and Claude Enterprise organizations. Claude Console organizations have a second option, the Claude Code Analytics API, which reports each user's Claude Code activity along with an estimated cost.